**I've used frameworks with separate before-request and after-response callbacks. Do I register two hooks like that in the Anthropic SDK?**

One function covers both. An Anthropic SDK middleware receives the request and a next handler (the following middleware, or the HTTP send at the end of the chain). Calling that handler forwards the request, and the call marks the dividing line: statements above it execute as the request goes out, and statements below it execute as the response returns. Finish by returning either the response you got or a replacement. In Python:

```python
def logging_middleware(request: APIRequest, call_next: CallNext) -> APIResponse[Any]:
    print(f"-> {request.method} {request.url}")  # on the way out
    response = call_next(request)
    print(f"<- {response.status_code}")  # on the way back
    return response
```